**All pods are Ready, so can I skip the verification and remove the leaked token's Secret?** *Claude Enterprise MCP tunnel on Helm, self-stored connect token.*

Don't skip it. Once no old pod is left and each new pod is Ready (connected to Anthropic), print the connect token Secret that each pod reads:

```bash
kubectl -n mcp-tunnel get pods -l app.kubernetes.io/instance=mcp-tunnel,app.kubernetes.io/component=gateway \
  -o jsonpath='{..env[?(@.name=="TUNNEL_TOKEN")].valueFrom.secretKeyRef.name}'
```

The output must contain the new Secret's name and nothing else. If another name shows up, or the new name is absent, stop and leave the old Secret in place for now. When the check passes, delete the old Secret that you recorded and keep the `mcp-tunnel` Secret. An install with another name uses that name wherever `mcp-tunnel` appears.